**Q: I set `max_tokens=1000` in the Anthropic Python SDK expecting a reply about that long, and got two sentences. Isn't that number the length Claude aims for?**

No. In `client.messages.create()`, `max_tokens` is a safety limit on response length, not a target. Take `claude-haiku-4-5`, the model used in the Claude Academy course "Building with the Claude API": it writes what it judges appropriate for your prompt and makes no attempt to reach the number you set. A two-sentence reply under a limit of 1000 is therefore normal.

The limit matters in the opposite case. With `max_tokens=1000`, generation stops after 1000 tokens even when Claude has more to say. Think of the value as a ceiling: short answers finish beneath it, and long answers get stopped when they hit it.